Wanting shorter failure output, a developer on a birdwatching log app pipes `ant` errors through a hand-written `sed` expression. It is brittle, and nobody else on the team wants to touch it.

The `ant` CLI has dedicated flags for Claude API error responses. `--transform-error` behaves like `--transform`, and `--format-error` behaves like `--format`, except that both act on the error response. To reduce the body to its `error.message` field:

```bash
ant beta:agents retrieve --agent-id agent_011CZZVDfwpymJkThABEftc3 \
  --transform-error error.message --raw-output
```

With no agent under that ID, the CLI prints the `404 Not Found` request line and then `Agent not found.` on stderr.

One behavior matters when writing the expression: if `--transform-error` matches nothing, the CLI prints the whole response body. Seeing the full body despite the flag means that the expression found no match in that response.